A sales rep named Kenji has a second call with a prospect tomorrow morning. The first call was long, and he also still owes the prospect a follow-up email. A short summary line won't be enough, since he wants the details of what each side said.

With TwinMind, the AI meeting memory app, connected to Claude, Claude can fetch the complete summary and the full transcript of that first meeting. Having the whole meeting context lets Claude do three kinds of work with it: draft follow-ups, recap decisions, or prepare the user for their next call. Kenji can ask Claude to pull the meeting from TwinMind and write the follow-up email, then ask it to brief him for tomorrow's conversation using the same transcript.